**Anonymous events on a Claude apps gateway deployment**

An OpenTelemetry event with an anonymous `user.id` and no `identity.source` can come from a Claude Code developer who uses a Claude apps gateway. Events logged before the developer signs in lack the gateway identity. This happens when a session opens signed out of the gateway, such as after the gateway has ended the sign-in. The affected startup events include `mcp_server_connection`, `plugin_loaded` and `managed_settings_resolved`.